"Where does the secret go?" A developer on a greenhouse-monitoring product has the shared secret for authenticating notifications about a Claude agent, and has threaded it through three Rust functions before finding no parameter to hand it to.

No such parameter exists on the call. The secret for verifying Managed Agents webhooks (HTTP deliveries from Claude Platform) belongs in the environment variable `ANTHROPIC_WEBHOOK_SIGNING_KEY`. A Rust SDK client built with `Client::from_env()` reads that variable, which leaves the beta `verify` method with two arguments only:

```rust
// `client` comes from Client::from_env(), with ANTHROPIC_WEBHOOK_SIGNING_KEY set
let event = client.beta().webhooks().verify(&body, &headers)?;
```

The developer sets the variable where the service runs and removes the extra plumbing. `body` has to be the raw request body. The call checks the signature and timestamp and returns the parsed event.